The in-app purchase is the last stage of signing up for Claude Pro on the Claude app for iOS. It comes after the user has tapped "Upgrade" on the "Get more Claude" card in Settings and then "Get Pro plan." At this point the user follows the payment instructions, and doing so completes the purchase of the plan.